**We run Claude for M365 through Amazon Bedrock. Shouldn't dictation work on desktop?**

*I assumed the desktop app was the only requirement. Everyone here has desktop Outlook and Excel, so voice prompts should be fine, right?*

The desktop app is only one of two requirements. Dictation in Claude for M365 is also limited to organizations that use direct Claude authentication. When Claude for M365 connects through a third-party platform, dictation isn't supported, even in desktop Excel, PowerPoint, Word, or Outlook. Amazon Bedrock is one such platform; Google Cloud Vertex AI, Microsoft Foundry, and LLM gateways fall under the same limit. With your Bedrock setup, your users won't have Claude's dictation and can turn to operating system or Office dictation instead.